A project lead at a logistics firm has just had Claude generate a design for a shipment claims application, and he asks himself what happens between this draft and actual development. The design came from the Pega Blueprint connector, which gives Claude access to the generation engine of Pega Blueprint, an AI-powered application design tool. Two things can follow. First, the result can be reviewed conversationally, so the lead can go over the stages, steps, data objects, channels and personas with Claude in the same chat. Second, the design can be carried into the Pega Platform for build. The conversation with Claude is where the design is produced and reviewed, and the Pega Platform is where it is taken to be built.